A team lead watches a coding agent retry the same blocked download, because all it learns is that someone said no. She wants the refusal to explain itself.

In the Anthropic Sandbox Runtime, the ask callback (the function that decides hosts no rule covers) can resolve to an object carrying an explanation:

```typescript
{ allow: false, reason: `${host} was not approved for this session` }
```

This denies the connection and reports `reason` in the violation line in place of the generic `user denied`. Whoever reads the `<sandbox_violations>` block, a model included, learns why and what to do instead. The sandboxed client reads the reason too, as the status phrase of the `403` that answers its CONNECT request.

Releases up to 0.0.79 would read this object as an allow, so she first checks that `SandboxManager.askCallbackDenyReason` is `true`.